A contractor maintaining a Windows tutoring app built on Zoom's video technology found that calls had stopped working one morning. Before spending a day stepping through code, she wanted a short list of basics to rule out.

The partner-built Zoom plugin for Claude, in Anthropic's GitHub repository anthropics/knowledge-work-plugins, has a checklist for this. It is titled "Video SDK Windows 5-Minute Preflight Runbook" and lives at:

```
partner-built/zoom-plugin/skills/video-sdk/windows/RUNBOOK.md
```

Its opening instruction is "Use this before deep debugging." The runbook covers Zoom Video SDK integrations on Windows, walking through credentials, lifecycle order, event handling, cleanup and a few quick probes. She can work down that list first and move on to detailed debugging if every check passes.